**Q: How should CSS for a small-business plugin page be organized so it follows the system's dark setting but still respects a manual light/dark switch?**

Anthropic's small-business plugin requires both themes on every artifact, meaning every HTML page a skill produces. Its `artifact-style.md` asks for a three-part structure for the color tokens (CSS variables), followed exactly:

1. Bare `:root` holds the light values.
2. A `prefers-color-scheme` media query holds the dark values and is guarded by `:not([data-theme="light"])`.
3. `:root[data-theme="dark"]` repeats those same values.

The arrangement lets an explicit toggle win in either direction. The guard in the second part keeps the media query from applying once `data-theme="light"` has been set, and the third part turns on the dark values whenever `data-theme="dark"` is set, whatever the system prefers.